**Computer use (beta) capability (Claude Enterprise custom roles)**

Computer use (beta) is a custom role capability on the Claude Enterprise plan. It grants access to computer use, which lets Claude see the screen and use the apps the user allows. The capability covers Chat and Cowork unified, the experience that combines chat and Claude Cowork, and it covers Claude Code, specifically the Code tab in Claude Desktop and the terminal on a Mac. It is rolling out to organizations gradually.